**Q: I keep seeing "personal connectors" mentioned for Claude in Slack. What are those, exactly?**

In Claude Tag, personal connectors are the tools you have added to your own claude.ai account, for example your email or your calendar. They belong to you, unlike Claude Tag connectors, which an admin attaches to a Slack channel for everyone in it. When you ask Claude for something in a Slack channel and the task needs one of your own tools, Claude can offer to use your personal connector to do it. A request to find an open slot on your calendar is a typical case. Claude asks for your approval before it starts using the connector in the channel.